**Q: `AnthropicAdminAPI()` from the Claude Cookbook throws "Invalid Admin API key format." before sending any request. Why?**

That Python wrapper for the Usage & Cost Admin API validates the key in its constructor. It uses the `api_key` argument if you pass one and otherwise reads the `ANTHROPIC_ADMIN_API_KEY` environment variable. Two checks follow, and each raises a `ValueError`:

```python
self.api_key = api_key or os.getenv("ANTHROPIC_ADMIN_API_KEY")
if not self.api_key:
    raise ValueError(
        "Admin API key required. Set ANTHROPIC_ADMIN_API_KEY environment variable."
    )
if not self.api_key.startswith("sk-ant-admin"):
    raise ValueError("Invalid Admin API key format.")
```

Your message comes from the second check: a key was found, but it does not start with `sk-ant-admin`. Get an Admin API key from the Claude Console and set the variable to it. A missing key produces the first message instead.